Deciding when to use Chat, Claude Cowork, or Claude Code, and how to use each one, is a question Anthropic answers for every stage of the startup journey from Idea through Scale. The answer takes the form of a product matrix. It appears in "The founder's playbook," the guide to AI-native startups that Anthropic published on May 14, 2026.